The agreement-structure check is the first screening criterion in triage-nda, the NDA skill of Anthropic's Legal plugin (anthropics/knowledge-work-plugins). It identifies the non-disclosure agreement's type as mutual, unilateral (disclosing party) or unilateral (receiving party). It then asks whether that type suits the business relationship, for example mutual for exploratory discussions and unilateral for one-way disclosures. Finally, it confirms that the NDA is a standalone agreement and not a confidentiality section embedded in a larger commercial agreement.